The Limitation of liability entry in the practice profile of Anthropic's commercial-legal plugin shows how playbook clauses are recorded. It has a standard position, acceptable fallbacks (what signed agreements show the team actually accepts), never-accept positions and accepted carveouts. A note labeled "From the seed docs" records any delta between stated and actual positions found in the seed documents, the agreements that the team shares during the cold-start interview. Indemnification, Data protection, and Term and termination use the same structure. Governing law and venue is sorted into Preferred, Acceptable, Escalate and Never lists instead.